Imagine an MCP server that listens at `docs-mcp.example.corp:8080` and accepts only the hosts on its allowed list. A route on a Claude Enterprise MCP tunnel points at that internal URL, so requests from the proxy arrive with that host and port in the `Host` header. Unless the server's list contains `docs-mcp.example.corp:8080`, the server turns the request away, and adding the value resolves the failure. The refusal appears in the proxy's log as `request completed` with status 421.